A developer can end up with `Bash` allowed and no sandbox on a Claude apps gateway although no policy grants that pairing. It happens when they match one group policy setting `permissions.allow: ["Bash"]` and another setting `sandbox.enabled: false`, which overrides `sandbox.enabled: true` in the `match: {}` policy. Listing the `Bash` policy first, with the entire `sandbox` block from `match: {}` copied into it, closes the gap. The risk comes from `policy_mode: layered`, which merges every matching policy and takes `sandbox` from the first-listed one that sets it.